A text-adventure game starts each chapter fresh. The developer's code writes a "story so far" paragraph, adds the player's next instruction, and sends both to the Claude API as a single user message. He has heard that home-written summaries break thinking on Claude Fable 5.1 and wonders whether his design is affected.

It is not. Models with preserved thinking run a prefix check, which compares thinking blocks sent back with the conversation that produced them. Trouble arises when turns holding older thinking are kept after a client-written summary. His request carries no such turns, so no earlier thinking is sent, and thinking produced from that point on is valid.

The message list has this shape in Python:

```python
messages = [
    {"role": "user", "content": story_so_far + "\n\n" + next_instruction}
]
```

The condition is that only the summary and the instruction go out, combined in that one user message.